**Telling MCP clients which scope is missing (C# SDK)**

When an access token is valid but missing a required scope, a Model Context Protocol (MCP) client learns what to request from a `403` challenge like this one, where the URL points to the Protected Resource Metadata (PRM) document:

```
WWW-Authenticate: Bearer error="insufficient_scope", scope="mcp:tools", resource_metadata="<PRM URL>"
```

No `403` challenge comes from the MCP C# SDK, so the server has to add it. Within `AddJwtBearer`, keep the PRM URL in `resourceMetadataUrl` and handle `JwtBearerEvents.OnForbidden`:

```csharp
OnForbidden = context =>
{
    context.Response.Headers.WWWAuthenticate =
        $"Bearer error=\"insufficient_scope\", scope=\"mcp:tools\", resource_metadata=\"{resourceMetadataUrl}\"";
    return Task.CompletedTask;
},
```